A board-game rules explainer calls the Claude API over raw HTTP, and its developer digs failure details out of the response text with a regular expression. The pattern misses half the cases.

Error responses are structured JSON, so parsing them replaces the pattern:

```json
{
  "type": "error",
  "error": {
    "type": "invalid_request_error",
    "message": "max_tokens: Field required"
  },
  "request_id": "req_011CSHoEeqs5C35K2UUqR7Fy"
}
```

The outer `type` is `"error"` and says only that the call failed. The specific error type is one level down in `error.type`, next to the explanation in `error.message`. The identifier `request_id` is at the top level, outside the `error` object.

```python
import json

body = json.loads(response_text)
kind = body["error"]["type"]
reason = body["error"]["message"]
request_id = body["request_id"]
```

In this Python snippet, `response_text` is the raw body of the failed response.